**Claude + Google Drive: it reads Sheets and PDFs too, not just Docs? And it can write back to Drive?**

Both points are correct. The Google Drive listing in the Claude marketplace says that, once Drive is connected, Claude can read and analyze the content of four kinds of files: Google Docs, Google Sheets, Google Slides and PDFs. The connection is not read-only either, since Claude can upload files directly to your Drive. Among the tools on the listing are `read_file_content` and `create_file`, and its tagline, "Search, read, and upload files instantly," names both reading and uploading.